The `option` package (`github.com/anthropics/anthropic-sdk-go/v2/option`) holds the Anthropic Go SDK's configuration functions, built on the functional options pattern. Calling one of them produces a `RequestOption`: a closure whose job is to mutate a `RequestConfig`. Where you hand that value over decides its reach. Options given to `anthropic.NewClient()` apply to every request from that client, and options given to a method such as `client.Messages.New()` apply to that call.

```go
client := anthropic.NewClient(
	option.WithAPIKey("my-anthropic-api-key"),
	option.WithHeader("X-Some-Header", "custom_header_info"),
)
```